Claude for Intune, the managed version of Claude for iOS for Enterprise plans, updates when the organization's IT team decides, on the condition that the organization installed it through Intune. In that setup the IT team controls update timing. This is the exception to the usual approach for Claude for iOS, in which a person who isn't seeing the latest features updates the app manually in the App Store.